Noor logs Claude Code's raw Anthropic Messages API traffic to study long sessions, but the bigger requests arrive cut off partway through the JSON.

The value of `OTEL_LOG_RAW_API_BODIES` decides how bodies are delivered. With `=1`, Claude Code emits `api_request_body` and `api_response_body` log events. Their `body` attribute holds the JSON-serialized payload, truncated at the content limit, which is 60 KB by default.

With `=file:<dir>`, Claude Code writes untruncated bodies to `.request.json` and `.response.json` files under that directory:

```bash
export OTEL_LOG_RAW_API_BODIES=file:/var/log/claude-bodies
```

The events then carry a `body_ref` path in place of the inline body. Noor ships the directory with a log collector or sidecar rather than through the telemetry stream. The variable works from the shell, user settings or managed settings, but not project or local settings, and the bodies can contain the full conversation history.